**Q: A colleague told me `parentSettingsBehavior` is mandatory or the Claude Desktop on 3P policy never reaches Code sessions. We've never configured Claude Code on its own. Do we need it?**

You don't, provided that none of Claude Code's four direct configuration sources is present. Those are a `managed-settings.json` file, an OS configuration profile for Claude Code, a Windows registry policy under `HKLM\SOFTWARE\Policies\ClaudeCode`, and, with the Claude API as the inference provider, server-managed settings.

Without any of them, the policy from Claude Desktop on third-party (3P) applies to Code sessions automatically, and `parentSettingsBehavior` can stay unset. The key matters once a session has one of those sources, because Claude Code then ignores Claude Desktop's managed policy by default, except in sessions that get `code` settings from a Claude apps gateway.